A game developer notices partway through an automated run that she described the wrong feature in her prompt. Claude keeps receiving that same prompt after every attempt to finish, and she wants to end the repetition now instead of waiting for it to run out.

The Ralph Loop plugin for Claude Code, in anthropics/claude-plugins-official, provides a command for this:

```
/cancel-ralph
```

It cancels an active Ralph loop, the cycle in which a stop hook blocks each exit and feeds the same prompt back. According to the plugin's help command, `/cancel-ralph` checks for the active loop state file, removes `.claude/.ralph-loop.local.md`, and reports the cancellation with the iteration count, so she can see how many rounds ran before she stopped it.